Every night, a publisher of technical manuals submits a large pile of drafting jobs together and collects the results in the morning. The jobs run on Claude Sonnet 4.6, and the developer set a very high ceiling on response length so that long chapters would fit. Now the pipeline is moving to Claude Sonnet 5.6.

These jobs are batch requests, and batch requests to Claude Sonnet 5.6 must be limited to 128,000 output tokens. The developer should go through the code that builds the nightly batch and bring `max_tokens` down to 128,000 or less on any request that asks for more. Chapters expected to run longer can be divided across several requests.

The limit is a migration step for code coming from Claude Sonnet 5.5, Claude Sonnet 5, Claude Sonnet 4.6, or Claude Haiku 5.5.